`display`, the Claude API thinking setting for how much of Claude's reasoning a response shows, has no effect on cost. Every `display` value leads to the same bill. Thinking tokens are charged as output tokens whether they are visible or not, so picking a value that hides the thinking text changes what the developer sees and leaves the charge where it was.